The iManage Work Connector for MCP, which connects governed iManage content to Claude, provides 14 tools. As listed on the iManage Work page of the Claude marketplace, they are `download_document`, `fetch`, `get_container_children`, `get_document_profile`, `get_document_versions`, `get_libraries`, `get_recent_documents`, `get_recent_workspaces`, `get_rows_from_csv_document`, `get_user_information`, `get_workspace_profile`, `get_workspace_templates`, `search` and `search_workspaces`.